**Q: Analytics chat in Claude keeps giving me roughly one month of data. How do I get a different period?**

Put the period in your question. Analytics chat, the Enterprise plan feature that answers questions about your organization's Claude usage, covers the last 30 days by default, which is what you get when you name no dates. To change the window, be specific: "show me daily spend since January 1" sets a start date, "for March" picks a single month, and "year to date" covers the year so far. If a chart is already on screen, a follow-up such as "what about just last week?" refines it in the same conversation.